**Q: With `bypassPermissions` in the Python Agent SDK, every permission check is switched off, right? I want my agent to have zero restrictions.**

Not quite. The `"bypassPermissions"` value of `PermissionMode` in the Python Agent SDK (`claude-agent-sdk`) bypasses most permission checks, which is different from all of them. Some controls still apply while the agent runs in that mode, so don't design your app on the assumption that nothing can ever stop a tool call.

```python
from claude_agent_sdk import ClaudeAgentOptions

options = ClaudeAgentOptions(permission_mode="bypassPermissions")
```

Use this mode with caution, since it removes most of the checks on tool execution. If all you need is for file edits to go through without approval, `"acceptEdits"` is the mode that auto-accepts them.